**Troubleshooting: a forced tool call returns a 400 error on Claude Opus 5.6**

**Symptom.** A Claude Messages API request with `"tool_choice": {"type": "tool", "name": "get_weather"}` works on Claude Haiku 5.5, where it forces a call to `get_weather`. After the model changes to `claude-opus-5-6`, the API answers with a 400 error.

**Cause.** Claude Opus 5.6 doesn't accept forced tool calls. Both forcing types fail: `tool`, which names one tool, and `any`, which demands a call to some provided tool. The same rejection applies to Claude Opus 5.5, Claude Sonnet 5.6 and 5.5, Claude Fable 5.2 and 5.1, and Claude Mythos 5.2 and 5.1.

**Fix.** Keep `tool_choice` at its default, `auto`, and state in the prompt when the tool should be used. Claude Opus 5.6 might still reply without calling it, so look for a `tool_use` content block before proceeding. In this Python SDK example, `weather_tool` holds your `get_weather` definition:

```python
import anthropic

client = anthropic.Anthropic()
response = client.messages.create(
    model="claude-opus-5-6",
    max_tokens=1024,
    tools=[weather_tool],
    tool_choice={"type": "auto"},
    messages=[{
        "role": "user",
        "content": "Use the get_weather tool to check the weather in Paris.",
    }],
)

calls = [b for b in response.content if b.type == "tool_use"]
if not calls:
    print("No tool call in this response")
```

If the inputs must follow the tool's `input_schema`, enable strict tool use by placing `"strict": true` in the tool definition. Each completed call then matches the schema.

**Related restriction.** Changing models won't enable forcing while the request uses manual extended thinking (`thinking: {"type": "enabled"}`). No Claude model allows a forced call in that mode, and the remedy is again `auto` plus prompt instructions.